**Q: I keep mixing up Delegation and Diligence in Claude Academy's AI Fluency for Small Businesses course. Which is which?**

Place them at opposite ends of the work. Delegation comes first: it means deciding what is worth handing to AI in the first place. Diligence comes last: it means verifying, attributing and owning the final product.

Suppose you want to understand a local zoning rule. Deciding that an AI should gather and summarize the background is Delegation. Verifying the finished result, attributing it and taking ownership of it is Diligence. In AI Fluency for Small Businesses these are two of four named skills. The other two, Description (communicating what you want) and Discernment (judging the response), operate in between.